**Q: I asked Cowork to reconcile my bank statement, and instead of results I got questions about my accounts. Did I write the prompt wrong?**

Nothing went wrong. After your first prompt in Claude Cowork, Claude may ask clarifying questions about your accounts before it proceeds. It can then build a plan, which appears in the sidebar for you to review. These steps help Claude reconcile more thoroughly and produce a more complete output. Answer the questions, read the plan in the sidebar, and Claude moves on to cross-referencing transactions across your bank statements and chart of accounts to identify what is off.